Is the difficulty finding the right documents, or getting the right summaries? A team struggling to explore and retrieve from a large legal collection needs the advanced retrieval method in which Claude ranks its own concise document summaries by relevance to a query, called summary indexed documents. A team whose summaries do not match its use case needs Claude trained on a custom dataset, called fine-tuning, which at present only Amazon Bedrock provides.